**Minimal Python call: auto-compaction with cached instructions**

*Q: Copy-paste starting point, please. Claude Opus 5.6, Python SDK, automatic compaction at the default threshold, and instructions that stay cached.*

Use the beta Messages endpoint, since threshold compaction is in beta:

```python
client = anthropic.Anthropic()
messages = [{"role": "user", "content": "Help me plan a data migration"}]

response = client.beta.messages.create(
    betas=["compact-2026-01-12"],
    model="claude-opus-5-6",
    max_tokens=16000,
    system=[
        {
            "type": "text",
            "text": "You are a careful database assistant...",
            "cache_control": {"type": "ephemeral"},
        }
    ],
    messages=messages,
    context_management={"edits": [{"type": "compact_20260112"}]},
)
```

The `compact_20260112` edit turns compaction on, and without a `trigger` it starts at 150,000 input tokens. Passing `system` as a list of text blocks lets you attach `cache_control`, which caches the system prompt apart from the conversation so that a compaction writes only the new summary to the cache.